State information reaches a Zoom RTMS client either as a change report from the server or as the reply to a request. For the stream, the change report is message type 8, the client's request is 19 and the server's reply is 20, named `STREAM_STATE_UPDATE`, `STREAM_STATE_REQ` and `STREAM_STATE_RESP`. For the session, the matching numbers are 9, 10 and 11, named `SESSION_STATE_UPDATE`, `SESSION_STATE_REQ` and `SESSION_STATE_RESP`. The Zoom plugin for Claude documents all six under `RTMS_MESSAGE_TYPE`.